**`tool_changes` missing from a compaction response (Anthropic TypeScript SDK)**

`tool_changes` can, in rare cases, be absent from a compaction response even though the messages that the compaction summarized added or removed tools. When that occurs, the model goes back to the tools listed in `tools`, and `BetaToolRunner`, the SDK's beta tool runner, doesn't detect it. If you need the change restored, call `addTools()` or `removeTools()` again after that compaction. Those methods belong to the `inline-tools-2026-09-15` beta.